**A 403 status from Wikipedia while fetching a page for Claude**

Python code that downloads a Wikipedia article with the `requests` library, in order to have Claude summarize it, is refused with status 403 if it relies on the library's default client identification. Wikimedia wants each client to say who it is. The fix is a dictionary of headers handed to `requests.get` through its `headers` argument. In the Claude Cookbook's web page summarization recipe, that dictionary has one entry:

```python
headers = {
    "User-Agent": "claude-cookbook-example/1.0 (https://github.com/anthropics/claude-cookbooks)"
}
```

The header that replaces the refused python-requests default is `User-Agent`.